A clinical research scientist expects her study drug might affect blood counts and liver tests. She wants the protocol to show who got worse after starting, and to flag worrying values.

The clinical-trial-protocol skill in Anthropic's anthropics/healthcare repository calls for shift tables, which go from each participant's baseline CTCAE severity grade to the worst post-baseline grade. The key lab parameters are hemoglobin, ANC (absolute neutrophil count), platelets, creatinine, ALT, AST and bilirubin.

For flagging, the protocol defines thresholds of Potentially Clinically Significant (PCS) values for each parameter and reports their frequency by treatment group. The skill's example thresholds are hemoglobin <8 g/dL, ANC <1.0 × 10^9/L and ALT >3× ULN (upper limit of normal). These are examples, so her protocol still has to define a threshold for every parameter. Continuous lab values are also summarized by mean, SD and change from baseline.